**Q: If my company hired Bain under its partnership with Anthropic, what would we actually be getting, and who would be behind the work?**

The partnership between Bain & Company and Anthropic, announced on August 25, 2026, gives clients Claude models combined with Bain's cross-industry experience in business transformation and AI deployment. On the people side, Bain's digital teams include more than 1,500 AI, data, analytics, architecture, and engineering experts. These specialists work alongside the firm's industry and capability practices. The client engagements the two firms described span AI strategy, technology modernization, and AI-enabled operations.